The success criteria of the Model Context Protocol (MCP) Governance Working Group are grouped under two time horizons, six months and twelve months. Both horizons are counted from the charter approval date, which is recorded in the Changelog, the dated list of changes kept in the charter. The charter labels the six-month horizon "by 2027 Q2" and the twelve-month horizon "by 2027 Q4", and those labels assume that approval happened in November 2026.